Nothing is kept server-side after the response when a Claude Messages API request includes a system instruction in the middle of its `messages` array. Such an instruction only changes the shape of the request, and it is processed along the standard inference path. The feature, mid-conversation system messages, is accordingly marked eligible for ZDR, short for zero data retention, subject to the restrictions that apply to Covered Models.